A network administrator at a property management company is retiring an old hostname. Before switching it off, he wants to know whether any of the company's AI agents still lists an outside server at that address.

For each Managed Agents agent ID he has, he calls Get Agent, the Claude API's beta endpoint at `GET /v1/agents/{agent_id}`, and reads `mcp_servers`, the array of the agent's MCP (Model Context Protocol) servers. In the example response, a server appears with three fields:

```json
"mcp_servers": [
  {
    "name": "example-mcp",
    "type": "url",
    "url": "https://example-server.modelcontextprotocol.io/sse"
  }
]
```

The address is in `url`, so he searches that field for the old hostname and notes the matching `name`. The `type` field holds only the word `"url"`, not the address. With no `version` query parameter, he sees each agent's most recent version.